**Q: My understanding is that QuickDesign jobs are tracked on the server, so I can leave one for hours without losing it. Have I got that right?**

You have. The state of a QuickDesign CLI job lives in QuickDesign's backend, which the README calls the BFF. It is kept in the `ugc_video_jobs` and `image_generation_jobs` tables, so you can leave a job for hours and pick it up later. To resume a video, use `video wait <provider> <jobId>`, and for an image use `image wait <requestId>`.

The results remain reachable too: the CLI's README states that result URLs, which are on R2 storage, don't expire.